The default of `upstream.allowed_ips` is three IPv4 ranges: `10.0.0.0/8`, `172.16.0.0/12` and `192.168.0.0/16`. This field tells `mcp-proxy`, the proxy in the Claude Enterprise MCP tunnel stack, which addresses or ranges it can connect to. Setting it substitutes the new list for the whole default rather than extending it. Any private range that other MCP servers still occupy therefore has to appear in the custom list too.